**Parts of my plugin are grayed out in Claude chat. Did the install break?**

If the grayed-out parts are hooks or sub-agents, the install is fine. A Claude plugin bundles several kinds of components, and they don't all run everywhere. Its skills and commands work in chat, in Claude Cowork, and in Claude Code. Its hooks and sub-agents run only in Cowork and Claude Code, which is why chat displays them grayed out. You can keep using the plugin's skills and commands in chat. When a task depends on one of its hooks or sub-agents, do that work in Cowork or Claude Code.